**A customer approved our app, logged out of Claude right away, and our token exchange failed. Coincidence?**

Probably not. In Claude Platform OAuth (beta), a code exchange returns `invalid_grant` if the person who approved has signed out. The same error has other causes to rule out:

- The authorization code expired or was already used. It lasts 5 minutes and works once.
- The code doesn't match the `redirect_uri` or the PKCE `code_verifier` that you sent. A mismatch uses up the code, so resending it with corrected values won't work.
- The customer approved again with the same scopes while their connection has a refresh token.

The token endpoint's JSON body also includes `error_description` alongside `error`.